**I've been copying from a couple of Zoom Probe SDK examples, and one sets a renderer option called `type` while another uses `rendererType`. I assumed one author just made a typo. Am I right?**

Probably not a one-off typo. The Probe SDK versioning reference in the partner-built Zoom plugin for Claude (in Anthropic's knowledge-work-plugins repository) lists this as a known compatibility risk, calling it "renderer option naming drift": the option appears as `type` in some docs and examples and as `rendererType` in others. The reference does not say which name is correct for a given release. Its upgrade checklist does tell you to compare the get-started docs, the API reference and the sample repo's behavior.